**Q: We don't have an OIDC issuer registered. Does that mean MCP tunnels are off the table for us?**

It doesn't. A registered OIDC issuer is a requirement of programmatic access, which is recommended but is only one of two ways for the tunnel stack to authenticate. MCP tunnels on Claude Platform (research preview on the Claude API) also offer manual authentication, where you provide static credentials yourself. There are two: the tunnel token, which you get from the Claude Console, and a server certificate signed by a certificate authority (CA) that you register in the Console. Don't skip the CA registration, because Anthropic won't connect to a tunnel that has no registered CA certificate.